Screenshots of newly built mobile apps were appearing in the team chat by the time the hour finished, Ussama Baggili of PwC told Anthropic. Earlier in the same session, participants had needed 15 to 20 minutes to get initial draft responses to an RFP, or request for proposal, ready for review, and a further 15 to 20 minutes to reach draft functional and technical specs. The session he was describing was PwC's internal training on Claude Code.